**A step-by-step guide to prompting techniques**

Students who want key prompting techniques laid out step by step have a course for that purpose in anthropics/courses, Anthropic's GitHub repository of educational courses. Anthropic calls the guide comprehensive and places it second, after Anthropic API fundamentals and before Real world prompting. An AWS Workshop version is available as well. The course's title is Prompt engineering interactive tutorial.